Callers of a beta method in a Claude SDK do not have to supply that API's beta value themselves, and a helper that depends on a beta never asks them to. The method or helper adds the required value by default and joins it with the caller's own betas. The header that receives the combined, comma-joined list is `anthropic-beta`. The contributor file CLAUDE.md in the anthropic-sdk-typescript repository lists this behavior under the rules shared across the Claude SDKs.